**Claude Code 2.1.327: commit instructions about secrets**

Claude Code 2.1.327, dated November 17, 2026, improved the way commits are made on newer models and in PowerShell. The change was to the instructions that Claude receives: Claude was told not to commit files that likely contain secrets. The release notes described the affected models only as newer models and did not list them by name.